Did a tool call make it through your Claude Enterprise MCP tunnel? A missing log line or an unexpected response code means you have to trace where the request failed. Seeing `200` or `202` at the moment of the call confirms a working tunnel, and a `401` ahead of sign-in is no cause for concern. These codes appear in `status` on `request completed` lines from `mcp-proxy`; pick the right line by matching the connector's hostname in `request_host`.